**Preparing and fixing YOLO datasets with Claude**

Dataset work for YOLO can mean building a set, converting it, uploading it, annotating it, analyzing it or debugging it, whether in Ultralytics Platform or on a local YOLO setup. On the Platform side it includes dataset management along with Smart and Batch Annotation. The Ultralytics YOLO plugin for Claude assigns these jobs to the skill named `yolo-datasets`.